**The first kept message after compaction**

The first kept message is the first message you send after the compaction block in the Claude API compaction beta (`compact-2026-09-04`). For its thinking and that of the other kept turns to stay valid on a model with preserved thinking, such as claude-opus-5-5, it needs a different role from the last summarized message, and it can't be a mid-conversation `role: "system"` message. Otherwise the API merges it into the last summarized message. One reliable method is to compact exactly the `messages` of a request you already sent.